Three fast tests can be run on a Zoom Meeting SDK integration on Linux. Initialization and authentication must succeed before the app tries to join or start a meeting. Joining or starting should then finish once on the target platform, with no stale state. Audio, video and share controls should react to the events expected of them. The Meeting SDK Linux preflight runbook in the Zoom plugin, part of Anthropic's knowledge-work-plugins repository, calls these tests its quick probes.